New hires keep asking Helen, an onboarding coordinator, where the travel policy is and how to request equipment. The answers exist in the company's internal handbook and knowledge base, but people cannot find them, and Claude has no view of those pages unless someone pastes them in.

Giving Claude access to internal documentation and knowledge bases is one of the reasons enterprises build desktop extensions. A desktop extension is an installable package that runs a Model Context Protocol (MCP) server, a connector between Claude and another system, locally on the user's machine for Claude Desktop. Extensions can connect to internal wikis, Confluence and other systems behind the firewall. Helen's company could build an extension for its knowledge base, have an organization owner upload it, and let new hires install it through Claude Desktop.